**Q: I'm brand new to this. A tutorial said my MCP server "uses stdio." Who starts the server, and how do the two sides actually talk?**

The client starts it. With the stdio transport in the Model Context Protocol (MCP), revision 2026-07-28, the client launches the server as a subprocess, and the two exchange messages over that subprocess's standard streams. The framing is newline-delimited, meaning a newline separates one message from the next. The messages themselves are JSON-RPC, which MCP requires to be UTF-8 encoded. Stdio is one of the two standard MCP transports; the other one, Streamable HTTP, sends each message as an HTTP POST instead of using a client-launched process.